**Does a transcript disappear when the session goes idle?**

*I've been treating Claude Managed Agents sessions as throwaway: close the stream, the agent goes idle, and the conversation is gone. Is that how it works?*

No. A Managed Agents session is a stateful resource, and its transcript persists until you delete it. Closing a stream connection or reaching `session.status_idle` isn't a deletion, so removing a transcript is an action you take yourself.

Managed Agents (beta) is also not eligible for zero data retention (ZDR). The exception is self-hosted Managed Agents under Legacy ZDR. The live preview events `event_start` and `event_delta` are never persisted, but that doesn't change how long the transcript is kept or the ZDR status.